**`timed_stream()`: timing a Claude API request**

`timed_stream()` is the Python helper that the Claude Cookbook's latency optimization notebook uses to measure latency. Its clock starts just before a streamed request is sent. It marks the first thinking text, the first answer text (time to first token, TTFT) and the end of the reply (time to last token, TTLT). Output tokens per second (OTPS) is not timed here; it is estimated by fitting TTLT ≈ calls × TTFT + output tokens ÷ OTPS + additional latency to the recorded runs.

```python
start = time.perf_counter()
with api.stream(**request) as stream:
    for event in stream:
        if event.type == "content_block_delta":
            kind = event.delta.type.removesuffix("_delta")
            if kind == "text" or (kind == "thinking" and event.delta.thinking):
                marks.setdefault(kind, time.perf_counter() - start)
```